Scheduled tasks in Claude Cowork normally run remotely, but one that has a folder assigned during manual setup depends on your machine instead. Such a task needs an awake computer and an open Claude Desktop app in order to run. Selecting the folder is what triggers this, by switching on the option called **Require this computer**, which only organizations with Computer access turned on are offered.